A machine learning engineer, Sofia, joins a team whose infrastructure lives on Google Cloud. She was handed a project and a region and told to point Claude Code at them. Browsing the `/` menu shows no matching entry, so she assumes her install lacks the option.

Claude Code includes a wizard for Google Cloud's Agent Platform, opened with `/setup-vertex`. It interactively configures authentication, project, region, and model pins. The entry is missing from her menu for a reason: the command is hidden until `CLAUDE_CODE_USE_VERTEX=1` is set. Until then Sofia must type the whole name.

```
/setup-vertex
```

Since this is her first time using Google Cloud's Agent Platform with Claude Code, she has another route as well. First-time users can access the same wizard from the login screen.